**Telling a single trusted-device removal from a bulk one**

Trusted devices can leave a user's account one at a time, or a security action can remove all of them at once. The Claude Compliance API feed at `GET /v1/compliance/activities` shows the two cases differently within the `trusted_device_revoked` activity. After a bulk removal, no individual device identifier is given, and the number of devices removed appears in `revoked_count`. After the removal of one device, the count is left out, and that device's identifier (such as "tdev_...") appears in `trusted_device_id`.